`Ctrl+O` toggles verbose mode in Claude Code, revealing Claude's thinking as gray italic text; otherwise thinking output is collapsed by default. Interactive sessions on the Anthropic API get redacted thinking blocks by default, so put `showThinkingSummaries: true` in your settings if you want full summaries when you expand. All thinking tokens generated are billed, whether they're collapsed or redacted.